# Questions and Answers: the `enroll_end_user` Action in the Claude API

**What does the value `"enroll_end_user"` stand for?**

It is the `type` value of the `UserProfileEnrollEndUserAction` object, which belongs to the Action URLs part of the Claude API's user profiles. The object describes one action: enrollment in a program by the end-user that the user profile represents.

**How does that object relate to `UserProfileAction`?**

`UserProfileAction` is the type for whatever action the person opening an Action URL takes. Its definition is `UserProfileAction = UserProfileEnrollEndUserAction`, so the enrollment object is the one member that the definition lists.

**Which field tells a reader what kind of action an object describes?**

The `type` field does, because `UserProfileAction` is discriminated by `type`. An action carrying `type: "enroll_end_user"` is a `UserProfileEnrollEndUserAction`.

**How is the URL itself created?**

A developer calls the Create Action URL endpoint with a POST request. The path includes the identifier of the user profile in place of `{user_profile_id}`:

```
POST /v1/user_profiles/{user_profile_id}/action_urls
```

**Where does the link lead, and who is it for?**

The link is meant for the end customer of the profile named in the path, and it sends that customer to the Verification Portal.

**Whose action does `UserProfileAction` describe?**

It describes the action of the person who opens the URL. For `UserProfileEnrollEndUserAction`, the one who enrolls in a program is the end-user that the profile represents.